**What stays open without the `read-only` type**

`read-only` is one of the types that `SELF_HOSTED_AGENT_PROXY_BLOCK_DANGEROUS_CLOUD_CALLS` accepts on Claude Code's self-hosted Agent Proxy. The variable adds best-effort blocks to calls that sessions make as the proxy's cloud identity. If its value leaves out `read-only`, some calls that manage VMs or deploy or run code stay unblocked, such as AWS Lambda calls and most ECS calls. This value blocks the other four types and still leaves those calls open:

```
SELF_HOSTED_AGENT_PROXY_BLOCK_DANGEROUS_CLOUD_CALLS=secrets,credentials,compute,storage
```

Rely on the identity's own permissions as the limit.